A regional retailer runs its inventory tools on one Linux machine and has no Kubernetes cluster. The sysadmin asked to make those tools usable from claude.ai worries that he must build a cluster first, and he wants to know what will be running.

A Claude Enterprise MCP tunnel, which connects a private Model Context Protocol (MCP) server to claude.ai, can be deployed either way: with Docker Compose on a Linux host, or with Helm on Kubernetes. Docker Compose matches his setup. One deployment of the tunnel stack, whether on a host or in a cluster, is called an install, and it typically has three parts:

* `tunnel-client`, the tunnel client, connects out to Anthropic.
* `mcp-proxy`, the proxy, matches request hostnames to routes.
* `setup`, the setup component, creates the proxy's server certificate and the certificate authority that signs it.